**Memory versions in Claude Managed Agents: how history is kept**

A memory store in Claude Managed Agents is a workspace-scoped collection of small text documents, called memories, that persists across sessions. The feature is in public beta under the `agent-memory-2026-07-22` header. Each time a memory is mutated, the platform writes a memory version: an immutable snapshot whose ID begins with `memver_`. These snapshots pile up for as long as the parent memory lives, and they are the basis for auditing changes and rolling back to an earlier state.

Every version has an `operation` field that names the kind of change behind it:

| Trigger | `operation` |
| --- | --- |
| `memories.create` at a new path | `"created"` |
| `memories.update` that changes `content`, `path`, or both | `"modified"` |
| `memories.delete` | `"deleted"` |

Host-side API calls are not the only source of versions. When a store is attached to a session, it is mounted in the container as a directory, and the agent edits it with ordinary file tools. Such an agent-side write to the mount is captured as a version too, labelled `"modified"`.

A version also says who made the change. Its `created_by` field is an actor object, and that object's `type` is one of `session_actor`, `api_actor` or `user_actor`. A version that has been redacted, meaning its content was scrubbed, additionally carries `redacted_at` and `redacted_by`.

Reading the present and reading the past use different calls. `memories.retrieve` always gives back the current head of a memory, its latest state. Earlier states come from the version endpoints, which the Python SDK exposes as `client.beta.memory_stores.memory_versions.*`.